**What exactly breaks if `axt-verify` is too old for the leaf format our log is writing? Everything, or only some events?**

Only the events whose leaves use the unsupported version. `axt-verify` is Anthropic's open-source verifier for the Access Transparency transparency log (beta). Every release rebuilds leaf version `0x01`, whereas `0x02` needs `v0.2.0` or later. Check yours:

```bash
axt-verify version
```

Once the log begins writing a version that your release cannot rebuild, each event with a leaf of that version is reported as a verification failure and the exit status is `1`. That includes events carrying none of the version's optional fields, such as a `0x02` event with no `user_profile_id`. Leaves in versions that your release does rebuild keep verifying as before.